Some clinical scaffold drugs have no public sequence, so their developability descriptors cannot be computed directly. One workaround is to use engineered research scaffolds of the same classes as stand-ins. Binder Gauntlet, the miniprotein binder design skill in anthropics/life-sciences, takes that route: such scaffolds, plus published de novo binders and folds, form 8 research proteins. Added to 16 marketed or clinical-stage proteins, they make up the 24-member public-sequence reference panel described in `binder-gauntlet/backtests.md`.